Quick check: on Claude Marketplace, Tanium Cloud is the endpoint one, yes? And what do Tenable and CrowdStrike offer?

Yes, Tanium Cloud's listing on Claude Marketplace describes it as "Real-time visibility and control across every endpoint." Tenable's product is Tenable Hexa AI, whose listing says it automates complex security workflows and transforms exposure intelligence into continuous action. CrowdStrike's product is CrowdStrike Charlotte AI, and its listing says it accelerates outcomes with autonomous intelligence "fueled by world-class expertise." All three appear on the "Agents and products" page among the Claude-powered software products from Anthropic's partners, and these descriptions come from their listings.